Professional excellence was the leading answer when Anthropic asked people about their hopes for AI. Employees explore and experiment when a rollout takes their existing strengths and points them at new tools, and they grow cautious when the rollout dwells on gaps in their knowledge. Leaders planning an AI rollout find this guidance in "Building AI-fluent organizations," a tutorial on Claude Academy.